**Q: Our team uses Claude on Google Cloud, the Anthropic managed option. I can't work out where the project and workspace go when deleting a skill. Are they headers?**

Both belong in the URL. For Google Cloud (Anthropic managed), the request to the beta Delete Skill endpoint looks like this:

```bash
curl https://claude.googleapis.com/v1/projects/$ANTHROPIC_GOOGLE_CLOUD_PROJECT/locations/global/workspaces/$ANTHROPIC_GOOGLE_CLOUD_WORKSPACE_ID/invoke/v1/skills/$SKILL_ID \
    -X DELETE \
    -H 'anthropic-version: 2026-10-21' \
    -H "Authorization: Bearer $(gcloud auth application-default print-access-token)"
```

The project follows `projects/`, the location is `global`, and the workspace ID follows `workspaces/`. After `invoke` comes the usual `/v1/skills/$SKILL_ID` path. For authentication, the bearer token is a gcloud access token printed by `gcloud auth application-default print-access-token`.